Many small businesses never issue purchase orders, so a vendor bill often arrives with no order document to compare it against. That gap becomes a problem only where the owner has stated a rule that purchases above some dollar threshold need a purchase order. Otherwise the right handling is a brief note and nothing more. The instruction to Claude comes from the ap-processor skill in Anthropic's small-business plugin, which puts it this way: "Absence of a PO is not an exception".